Searching a company's documentation from Claude, in the middle of other work, is possible for that company's users when the docs are published on Mintlify. What makes it possible is an MCP server, the link through which Claude reaches the docs, and one is included with each Mintlify site. The Claude Marketplace listing for the Mintlify documentation platform files this under "Docs in Claude".